# Design note: renaming `cli` to `code` in a gateway policy that serves Claude Desktop

**Context.** Our Claude apps gateway serves Claude Code and Claude Desktop. Each policy in `gateway.yaml` keeps its Claude Code settings under `cli` and carries a `desktop` key. We want those settings to govern Claude Desktop's Code tab, which is what the `code` key offers for everything except some provider and model variables.

**Requirements.** The `desktop` key is already present, and even an empty `desktop: {}` would count. Three requirements remain: Claude Desktop 2.9939.2 or later, Claude Code managed settings that name this gateway on whichever machine runs the session (the remote host when a developer works over SSH), and an HTTPS path from that machine to the gateway on a private network.

**Decision: client settings first, rename second.** We deploy the client-side managed settings to every session machine and only then change `cli` to `code`.

**Why the order matters.** On Claude Desktop 2.9939.2 or later, a machine that doesn't name the gateway, or lacks the private HTTPS path, fails in one of three ways after the rename. Over HTTPS with bundled Claude Code v2.1.296 or later, the Code tab won't start, and the user's prompt gets a reply explaining why. Over HTTPS with an older bundled version, the tab opens without our `code` settings and nothing in the session reports it. Over plain HTTP, the tab opens without them regardless of the bundled version.

**Accepted side effect.** Because our policies have a `desktop` key, a `code` block holding settings turns off the WebSearch tool in Cowork, Chat and the Code tab. Users should be told before the rollout.